**Claude Code inside another platform**

Raj administers developer tools for a hardware maker. His managed model settings take effect when engineers run Claude Code directly. One group, though, works through a platform that has Claude Code built in, and their sessions follow that platform's model choices instead of his.

This is expected on platforms that embed Claude Code and set `CLAUDE_CODE_PROVIDER_MANAGED_BY_HOST`. There the host, meaning the embedding platform, has its model configuration take precedence over managed model settings, so Raj should make model changes for that group in the host's configuration.

One control still holds. A managed `availableModels` allowlist, which limits the models people can select, stays in force unless the host supplies its own allowlist. To keep that group within approved models, Raj sets `availableModels` in managed settings and asks the platform's operators whether the host provides a list of its own.